`Your account or API key may still be in the config file. Run claude auth logout.` is a Claude Code message that can follow `/logout` or `claude auth logout`. The current process was signed out, but Claude Code couldn't confirm that `~/.claude.json` no longer holds your account. Either the save didn't land, or the file couldn't be read back for checking. An API key created by a Console login on Linux or Windows may also remain there. Retry the save from your shell:

```bash
claude auth logout
```